A youth soccer league offers two Claude-based helpers over its hosted fixture calendar. The one for families only answers "when and where do we play?". The one for coordinators may propose changes, but a person has to approve anything that alters the calendar.

These are the two cases in which denylisting write or destructive tools is the recommended pattern for the MCP connector: read-only assistants, and applications that want human confirmation before state changes. The connector is a beta Messages API feature for remote Model Context Protocol (MCP) servers. In the `mcp_toolset`, each unwanted tool gets `"enabled": false` under `configs`:

```json
{
  "type": "mcp_toolset",
  "mcp_server_name": "google-calendar-mcp",
  "configs": {
    "delete_all_events": {"enabled": false},
    "share_calendar_publicly": {"enabled": false}
  }
}
```

Tools left off the list stay enabled by default, so a read-only helper has to name each write tool that the server offers.